A data analyst at a hotel group builds a chart of Cowork usage and finds the records uneven: most contain no conversation content, while those from a few long-neglected front-desk computers do. Nobody has chosen any content options.

The Claude Desktop version is the likely reason. Cowork monitoring, the OpenTelemetry export for Team and Enterprise plans, has two content settings: the **Content capture** checkboxes in **Organization settings > Data and privacy** and the `otlpContentCapture` managed configuration key on each device. With neither set, events carry metadata only on current versions of Claude Desktop, on the web, and in the mobile app. Some older versions of Claude Desktop send content anyway. To get uniform metadata-only records, the analyst asks IT to update the front-desk computers to a current version of Claude Desktop.